Does the choice of model decide which requests in a Claude Platform workspace get Zero Data Retention with a customer-owned bucket? It doesn't. After the arrangement is in effect for a workspace, a request to Claude Fable 5.2 and a request to a model with no data retention requirement are both covered. This workspace-wide behavior belongs to Enterprise Frontier Safeguards (EFS), a beta for eligible organizations. EFS excludes what platform features keep for their own use, including code execution containers and Claude Managed Agents sessions.